What is working, what is not, and where Claude's capabilities are heading: Anthropic named these three subjects when it invited semiconductor teams to an open ask-me-anything (AMA) session. "Bring your questions!" the listing says, and it names Eric Burns, Mahima Rupakula and Jeff Garcia of Anthropic as the featured speakers who take them. The session is a webinar, offered on demand, under the full title "Claude Code for Semiconductor Teams: Live AMA with Anthropic's Applied AI Team."